**Q: My MCP server needs the user's API key for a third-party service. I figured I'd pop up an elicitation form with a text field and have them paste it in. Any problem with that?**

That design violates the specification. Under the 2026-07-28 Model Context Protocol (MCP) specification, servers MUST NOT use form mode elicitation to request sensitive information such as passwords, API keys, access tokens or payment credentials. Form mode collects data in-band, so anything typed into the form is exposed to the MCP client.

For an interaction involving such information, your server MUST use URL mode, which sends the user to an external URL so the secret does not pass through the client. Check first that the client declares `url` support, since servers must not send elicitation requests in a mode that the client doesn't support.